A developer supporting a device company's regulatory group works in Claude Code all day. He has been asked to try out protocol drafting for a phase 3 study and would prefer not to leave Claude Code to upload a ZIP file in Claude.ai.

The Clinical Trial Protocol Draft Generation demo skill installs in Claude Code with two commands, run in this order:

```
/plugin marketplace add anthropics/life-sciences
/plugin install clinical-trial-protocol@life-sciences
```

The first adds the `anthropics/life-sciences` marketplace, and the second installs `clinical-trial-protocol` from it. The skill digests initial documentation about a new medical device or investigational drug and generates an initial phase 2 or 3 trial protocol draft. It is a sample meant to be customized, so he should review its README.md file before using it.